**`-j ACCEPT` exceptions on Claude Managed Agents sandbox nodes**

`-j ACCEPT` rules go ahead of each of the two DROP rules (mangle `PREROUTING` and `INPUT`) that block Claude Managed Agents sandbox pods from their Kubernetes node, in two cases. With NodeLocal DNSCache, accept the cache's address on port 53, for UDP and for TCP. With kube-proxy in IPVS mode, accept the cluster DNS Service's address on port 53, the `cma-dispatcher` Service's address on TCP port 8443, and an in-cluster server on its Service's address and port. Each rule names one address, one protocol and one port, since accepting an address on every port opens the kubelet.